**Getting an objective signal about output quality**

Anyone evaluating a prompt needs some measurable way to tell whether the outputs it produces are good. The usual form of that measurement is a score on a scale that runs from 1 for poor quality up to 10 for high quality. In Claude Academy's course on Claude with Google Cloud's Vertex AI, the part of a prompt evaluation workflow that receives model output and hands back this kind of feedback is called a grader.